**Telling Claude when disk space runs low in Claude Code**

Claude Code v2.1.304 or later can alert Claude once the filesystem holding the working directory drops under a chosen amount of free space. The alert takes the form of a system reminder stating the space that remains. You pick the threshold as a whole number of GiB and assign it to `CLAUDE_CODE_WARN_DISK_FREE_GIB`. No reminder is sent when that variable is absent, set to `0`, or written with anything besides plain digits. Claude Code ignores it in a settings `env` block, so it must come from the launching environment.

```powershell
$env:CLAUDE_CODE_WARN_DISK_FREE_GIB = "10"
claude
```